An agronomy researcher analyzes field trial data in Claude chats most days, using the Claude Science research tools. She keeps a sticky note on her monitor reminding her to get each analysis double-checked, and she also keeps an eye on how quickly she goes through her usage.

Claude Science offers two ways to have Claude check its work after it has run code. The first is manual: she runs the Reviewer, the feature that has Claude check its work, from the chat's activity panel whenever she wants a check. The second is to turn on auto-review. The tradeoff is that auto-review draws down her usage faster. If forgetting is her bigger worry, auto-review fits. If usage is tight, running the Reviewer on selected analyses fits better. Auto-review doesn't run in Cowork, so that option would not help in Cowork tasks.